**Slow first reply after a lunch break**

A team's coding helper, built on the Claude Messages API, answers quickly all morning and then lags on the first question after a 40-minute pause, although it warmed its system prompt at launch. The cached prefix expired: warming does not exempt an entry from the default 5-minute lifetime. Keeping that default cache alive takes a new `max_tokens: 0` request at intervals of 5 minutes or less. Gaps as long as this one are better served by switching to the 1-hour cache duration.